**Is Claude token counting limited on AWS?**

*A teammate told me that on AWS you can only pre-count tokens for a few older Claude models. True?*

That holds for only one of three AWS options. Token counting, which estimates a message's input tokens before you send it, is available through the Messages API for all models on Amazon Bedrock. Claude Platform on AWS has the same full coverage: all models, through the Messages API.

Your teammate is probably thinking of Amazon Bedrock (bedrock-runtime), which is treated as a separate platform. It supports token counting for a subset of models, namely Claude Opus 4.6, Claude Opus 4.5, Claude Sonnet 4.6, and Claude Haiku 4.5. Check which of the three your application calls before deciding whether a model is covered.